Before tuning began, the engineer behind a Claude-powered assistant for a farmers' cooperative checked her eval carefully and found it sound. Weeks later, questions on seed ordering keep failing, and she rules out the grader because it passed that early check.

In eval hill-climbing, Claude Platform's loop of measuring and revising an app against a fixed eval, proving the eval trustworthy at the start does not rule out mid-run grader drift. A rubric can be subtly wrong for just one feature. A canonical answer, the reference that outputs are graded against, can have gone stale. Neither appears as an implausible jump in score. Both appear as a feature that won't move whatever content is added. Once the seed ordering bucket has resisted three rounds of correct-looking content, she should re-read its rubric before writing a fourth.